**Empty `plugins` and missing `description`**

`plugins` holds the entries of a Claude Code marketplace, and `description` explains what the marketplace offers. When `plugins` in `marketplace.json` is empty or no `description` is given, `claude plugin validate` responds with a Warning rather than an Error:

```text
Marketplace has no plugins defined
No marketplace description provided. Adding a description helps users understand what this marketplace offers
```

The first line refers to `plugins` and the second to `description`.